**We held some eval tasks aside at the start of our Claude API latency search. When do they get used?**

They're for the final re-run, the pass that supplies the numbers you report. Once the two results are settled (fastest at no more than today's cost per task, and fastest within the cost limit), run a fresh full pass containing each result, up to two of the configurations tied with it, and the baseline, which is your current setup. Where tasks were set aside, that pass runs on them.

A search with no set-aside tasks still does the final re-run as a fresh full pass over the eval. Either way, the reported figures come from this re-run and not from the earlier passes.